**A Claude Code mod is held back after you stop a turn**

After you stop a turn in Claude Code, such as by pressing Esc, a mod that attempts to begin work by itself is not allowed to. The block lasts until your next message, after which some of the mod's work resumes on its own. Anything you were waiting for that stays missing can be requested again, or you can rerun the mod's command. No repair is needed. Claude Code signals this situation with the toast `stopped · type a message to continue`.